**What does "aggregator" mean in the MCP Registry world? I keep seeing the word and can't tell whether it's part of the registry itself.**

It is separate from the registry. An aggregator is a downstream consumer of the MCP Registry (the registry of Model Context Protocol servers): it takes the registry's data and provides additional value on top of it. A typical example is a server marketplace that lists MCP servers and adds user ratings and security scanning.

If you plan to build one, account for the registry's stage of development. The MCP Registry is currently in preview, so breaking changes or data resets may occur before general availability. Problems that you run into can be reported on GitHub at https://github.com/modelcontextprotocol/registry/issues.